**Q: I'm trying to pull the plan out of the `EnterPlanMode` result, but I can't find a plan field. Is my SDK broken?**

Nothing is broken. In the Claude TypeScript Agent SDK, the `EnterPlanMode` tool returns only a confirmation that plan mode was entered, and its output type has a single string field:

```typescript
type EnterPlanModeOutput = {
  message: string;
};
```

There is no plan, file path or status flag in `EnterPlanModeOutput`. The `plan` field you are thinking of belongs to a different tool, `ExitPlanMode`, whose output reports the plan state after exiting plan mode and types `plan` as `string | null`. Use the `message` from `EnterPlanMode` to log or display that plan mode started.